# Decision guide: can this federation rule be enabled for this workspace?

Before calling the Claude API's Add Federation Rule Workspace endpoint (`POST /v1/organizations/federation_rules/{federation_rule_id}/workspaces`) to enable a workload identity federation rule, answer four questions.

**Do the rule and the workspace share your organization?** Both have to belong to it. If either one lies outside your organization, this requirement is not met.

**Is the rule archived?** If it is, expect HTTP status 400, because the endpoint rejects archived rules.

**Which `oauth_scope` does the rule have?** For `workspace:developer` and `workspace:inference`, you can manage the rule over the API with an OAuth token; the endpoint requires an OAuth access token with the `org:admin` scope and does not accept Admin API keys. For any other scope value, a Console session may be needed.

**Is the rule's target service account a member of the workspace?** The answer does not decide whether enablement succeeds, since membership is not checked at that point. It decides whether the rule is usable afterward:

- When the workspace is the default workspace, the target service account counts as a member implicitly.
- When the workspace is another one and the target is a member, the membership condition for token exchange is satisfied.
- When the workspace is another one and the target is not a member, token exchange into it is rejected, even though the rule shows as enabled.